The `/content` endpoint, titled "Download file content" in the Claude Compliance API reference, returns the binary content of a file referenced in chat messages. Its full form is:

```
GET /v1/compliance/apps/chats/files/{claude_file_id}/content
```

It is the sibling of the metadata endpoint, which uses the same path without the `/content` suffix and returns only a description of the file.